Kenji administers Claude Code's sandbox settings for developers whose home folders are links to `/data`. With Bash sandboxing on, Claude's shell commands run in a sandbox, and behind a symlinked home directory they can't write to allowed `~/` paths until real paths are added. Kenji is about to add `/data/you/work`, but `~/work/secrets` is supposed to stay blocked.

Deny entries come first. Each deny entry that matches, contains, or is inside an allowed path needs its real path added beside it. Otherwise the sandbox may not enforce the entry. In each settings file, Kenji checks:

- `denyRead`
- `denyWrite`
- `credentials.files`
- the `Read` and `Edit` deny rules

In a permission rule, the real path starts with `//`:

```
Read(//data/you/work/secrets/**)
```

He keeps the existing `~/` entries and moves on to the allowed paths afterward.